An accountant at an architecture firm charges Claude spend to cost codes by matching Project names in a spreadsheet. The `tags` filter on the Claude API's Get Cost By Dimension endpoint does that matching. `tags[claude_project][cost_code][]=CC4410` matches the tags of the claude.ai Project the usage ran in. `tags[claude_apps][cost_code][]=CC4410` matches the value that `tags.claude_apps[cost_code]` shows in `group_by[]`.

```http
GET /v1/organizations/analytics/cost?starting_at=2026-09-01T00:00:00Z&tags[claude_project][cost_code][]=CC4410
anthropic-beta: analytics-usage-cost-2026-08-24
```

Keys and values are part of the URL, so they can appear in request logs. A request with this filter gets a 400 for a parent organization's API key, or where the organization can't use these tags. The beta endpoint needs an API key with the `read:analytics` scope or an Admin API key and is unavailable to organizations with HIPAA readiness enabled.